**Q: We've run NetSuite for years. If stock falls below the stored reorder point, I assume Anthropic's inventory-planner skill just tops it back up?**

Not for an item that has stopped selling. The inventory-planner skill in Anthropic's small-business plugin says zero sales in 28 days means stop buying, even when a reorder point set years ago in an ERP (a business system such as NetSuite) says otherwise. Following that number ties up working capital in stock that does not sell.

The skill tells Claude to call the reorder point stale, recommend no reorder, state the units and dollars tied up, and suggest clearing them. Its bad example sees a reorder point of 24 and 6 on hand, then orders 18. The good one reads:

```
Zero units sold in 28 days. The stored reorder point says 24 — that is stale.
Not a reorder. Six units, USD 340 tied up. Worth clearing.
```